**Setting up a scheduled job to spot out-of-band edits to our Anthropic resources. Which commands go in it?**

Put two commands on the same schedule:

```bash
terraform plan
terraform plan -refresh-only
```

The first catches drift, meaning changes made outside Terraform to what the Anthropic Terraform provider manages. The second shows a federation rule that someone enabled in another workspace.

The refresh-only plan comes with a timing condition. It reports that federation rule change only if no `terraform apply` has run since the change was made. If an apply lands between the edit and your scheduled job, a clean refresh-only result doesn't prove that the rule was left alone.